**Tracking cost and resuming after a failed run**

A Claude Agent SDK run that ends in an error still reports its cost, token use, turn count and session, through `total_cost_usd`, `usage`, `num_turns` and `session_id`. A session crash is the exception: there may be no result at all, or an `error_during_execution` result with possibly zeroed cost fields and a `null` `stop_reason`. Python code must also allow for `None` in the optional fields `total_cost_usd`, `usage` and `model_usage`.

```python
from claude_agent_sdk import ResultMessage

def log_run(message: ResultMessage):
    print(message.session_id, message.num_turns)
    if message.usage is not None:
        print(message.usage)
```